Attendees could follow talks in either English or Japanese through live simultaneous interpretation, offered in both directions for the whole of Code w/ Claude 2026 Tokyo. English was the main language of the sessions and the language of office hours. The sessions given in Japanese carried a label on the agenda, among them "The last mile is the spec" from Tsukumo Labs Inc. and "Code less, query more with sub-agents and data" from primeNumber Inc., both on the Founder stage.